Could anyone on the team make use of the result? If so, Claude Tag users should put the request to Claude in the open, in the public channel that is home to that work. Sending it as a DM instead would leave the answer with one person, even though others could have benefited from it.